**We've used Claude on Amazon Bedrock for a long time and are migrating to Claude Platform on AWS. Will we now manage a subscription with Anthropic directly, or is it still billed like any native AWS service?**

Neither description fits. Subscription and billing for Claude Platform on AWS run through AWS Marketplace (https://aws.amazon.com/marketplace), and that is where you manage them. AWS still sends the invoice, and AWS commitment retirement stays the same, but the channel moves from native AWS service billing to Marketplace.

Check your commercial terms before moving. Negotiated discounts and AWS Marketplace private offers do not carry over automatically between Bedrock and Claude Platform on AWS, so arrange terms for the new platform with your Anthropic account representative.